An effect size in her results looks larger than a psychology lecturer expected. She ran the analysis with Claude Science in Claude and wants to know where the number came from and whether it holds up.

For the first question, she asks Claude how the number was made, and the same works for a figure. For the second, she can have Claude check its work once it has run code with Claude Science. She either runs the Reviewer from the chat's activity panel or turns on auto-review. Auto-review draws down her usage faster.

Neither option replaces her own judgment. Claude can make mistakes, so she should check any result herself before she relies on it.